**Q: Exact cell formats in a datapack-builder workbook?**

Step 3.2 of the datapack-builder skill (investment-banking plugin, Anthropic's financial-services repository) sets the rules that Claude applies to every tab. Headers are bold, left-aligned and in 11pt font. Financial data in millions uses the currency format `$#,##0.0`, while operational data uses `#,##0` with no dollar sign. Percentages use `0.0%`. Years are stored as text to prevent comma insertion, so that 2024 doesn't display as 2,024. Negative numbers appear in accounting format with parentheses. For underlines, the rule is a single line above subtotals and a double line below totals.